A mobile game studio has players across several continents. Its developer maintains an English help bot and a Spanish copy of it, and routes every other language through a translation step. Each new market means another bot or another translation process to look after.

Scalable multilingual support is one of the reasons to choose Claude over other large language models for customer support chat. Claude can engage in conversations in over 200 languages, so a separate chatbot or an extensive translation process for each supported language is not needed. On Claude Platform, the studio can build one support chatbot with the Claude API and let it serve players across those languages. The planning work is the same as for any Claude support chatbot: outline the ideal player conversation and break it into tasks that can be prompted and evaluated.